**New here. Our support widget uses Claude Sonnet 5, and reply lengths swing wildly between users. Did I misconfigure something?**

No misconfiguration is needed to explain that. Claude Sonnet 5 sizes its response to the complexity of the task and has no fixed default verbosity. A simple lookup usually gets a shorter answer, while an open-ended request for analysis usually gets a longer one, so users asking different kinds of questions see different lengths.

If your widget depends on a particular style or level of brevity, tune the prompt. To cut verbosity, you could add:

```text
Provide concise, focused responses. Skip non-essential context, and keep examples minimal.
```